A freelance engineer building a live captioning tool for Zoom webinars wants a small, concrete way to make sure her server opens only one connection per stream.

The RTMS lifecycle document in the partner-built Zoom plugin shows such a pattern for RTMS, Zoom's media streaming flow. It keeps an `activeSessions` Map keyed by `rtms_stream_id`:

```javascript
const activeSessions = new Map();

function handleRTMSStarted(payload) {
  const streamId = payload.rtms_stream_id;
  if (activeSessions.has(streamId)) {
    console.log('Already connected to this stream, ignoring');
    return;
  }
  activeSessions.set(streamId, {
    startTime: Date.now(),
    idValue: payload.meeting_uuid || payload.session_id
  });
  connectToRTMS(payload);
}

function handleRTMSStopped(payload) {
  const streamId = payload.rtms_stream_id;
  activeSessions.delete(streamId);
  // ... cleanup
}
```

When a started event names a stream already in the Map, the handler returns without connecting. For a new stream, the session is recorded first and `connectToRTMS(payload)` is called afterwards. The stop handler deletes the entry with `activeSessions.delete(streamId)`. The document calls this tracking critical because it prevents duplicate connections to the same stream.